A developer who runs a Go backend for a recipe-planning app wants to see how long each call to Claude takes. So far she has wrapped every call in a hand-written timer that writes to the log, and the timers are starting to clutter her handlers.

The Anthropic Go SDK supports OpenTelemetry tracing, which records work as timed units called spans. To use it, she registers a tracer provider, the OpenTelemetry object that creates and exports spans, as the global provider. Order matters: registration has to happen before the first call that she wants traced. After that, an ordinary client works.

```go
// provider is a tracer provider created at startup
otel.SetTracerProvider(provider)

client := anthropic.NewClient()
```

`otel` is the package `go.opentelemetry.io/otel`. Because the provider is global, `anthropic.NewClient()` needs no tracing option here.